# Code review: schema classes for structured outputs in the Claude Java SDK

**Context.** The change adds a schema class for structured outputs, the feature that makes Claude return JSON matching a schema. The Claude Java SDK derives that schema from a class and converts the JSON response back into an instance.

**Submitted code:**

```java
class Catalog {
    class BookList {
        public List<String> books;
    }
}
```

**Comment 1: make the class `static`.** `BookList` is a non-static inner class. The SDK deserializes responses with Jackson Databind (`com.fasterxml.jackson.databind`), and Jackson is unable to instantiate such classes. Declare it at the top level or as a `static` nested class:

```java
class Catalog {
    static class BookList {
        public List<String> books;
    }
}
```

**Comment 2: keep the wrapper class.** The author asked whether the list could be a local variable and the wrapper dropped. It can't. Java keeps generic type information for fields in the class's metadata, while other scopes are subject to generic type erasure, which discards type arguments. A field such as `BookList.books` of type `List<Book>` yields a schema, but a local variable of type `List<Book>` does not yield a valid one.

**Comment 3: know what conversion errors contain.** When converting JSON to a class instance fails, the SDK puts the JSON response in the error message to aid diagnosis. If a response might hold sensitive information, avoid logging it directly, or redact those details from the message.

**Comment 4: expect an early schema check.** Passing the class to `outputConfig(Class<T>)` validates the derived schema locally, with no request sent. The API validates the schema again when the request arrives.